**Looking for separate "add plugin" and "delete plugin" calls for a Claude Tag Bundle. Where are they?**

The Bundle plugins endpoints, listed under `beta/organization/claude_tag/bundles/plugins` in the API reference, get and update a Bundle's plugins. Adding and removing both go through update, which replaces the whole list. A Bundle (ID prefix `capp_`) gives Claude tools in Slack. In the Python SDK:

```python
import anthropic

client = anthropic.Anthropic()
bundle_id = "capp_011CZkZjLP1cWxj5EtMmdgbq"

current = client.beta.organization.claude_tag.bundles.plugins.retrieve(bundle_id)

client.beta.organization.claude_tag.bundles.plugins.update(
    bundle_id,
    plugin_ids=[*current.plugin_ids, "plugin_01Mr2wP7sU3aJ8vX5cY6nS9t"],
)
```

Reading takes `read:claude_tag` and changing takes `write:claude_tag`, on an Enterprise Admin API key. Start from a fresh read, since any ID you omit is removed, even one added in claude.ai after your read. An update can also end a running session and start a new one. The Claude Tag API is in beta, for Claude Enterprise organizations only.